**Lab notebook: counting what a Claude coding agent actually obeys**

*Aim.* Before touching the scaffold instructions (the process rules around the task) in our Claude API agent's prompt, run an engagement census: for each rule, count the artifacts it demands in transcripts we already have.

*Candidates to count.* Plan-file writes, forced reasoning blocks, capped or repeated reads, per-edit suite runs, narration phrases.

*Correction step.* A marker that appears in the prompt inflates the raw total, and static text then looks like model engagement. The prompt's own occurrences have to come off. This Python helper assumes that each stored transcript contains the prompt text exactly once:

```python
def corrected_count(transcript, prompt, marker):
    return transcript.count(marker) - prompt.count(marker)

def runs_engaged(transcripts, prompt, marker):
    return sum(corrected_count(t, prompt, marker) > 0 for t in transcripts)
```

*What to expect.* A split result is normal. In one measured benchmark case, 17 of 20 runs engaged with a plan-file instruction, while a forced-reasoning ritual in the same census scored zero everywhere. That case names no model version, so our counts on our model may differ.

*How to read a near-zero row.* The model is ignoring that text. Cutting it will not lower our cost, because ignored text triggers no work and is nearly free for as long as it stays cached. Such rows come off the list of expected savings, and attention goes to the rules with high corrected counts.